# Worked Example: Fetching a User's Cloud Recordings with Zoom GraphQL

A developer wants the download links for one user's Zoom recordings within a date range. The GraphQL reference in the Zoom plugin, a partner-built plugin in Anthropic's knowledge-work-plugins repository, shows that the beta Zoom GraphQL API can do this, because Cloud Recordings has full query support. It has no mutations, so the beta reads recordings without changing them. Dashboards are in the same position, while Chat Channels, Groups and Reports also lack mutations and can be queried only in part.

The query places `recordings` inside `user` and takes the two range limits as `DateTime!` variables:

```graphql
query GetRecordings($userId: ID!, $from: DateTime!, $to: DateTime!) {
  user(id: $userId) {
    recordings(from: $from, to: $to, first: 50) {
      edges {
        node {
          id
          topic
          startTime
          duration
          totalSize
          recordingFiles {
            id
            fileType
            fileSize
            downloadUrl
          }
        }
      }
    }
  }
}
```

Every recording node reports a `totalSize`, and its `recordingFiles` list supplies the type, size and `downloadUrl` of each file.

To run it, the developer hands the query text and the variables to the reference's JavaScript helper, which sends both as JSON in a POST request:

```javascript
async function graphqlQuery(query, variables = {}) {
  const response = await fetch('https://api.zoom.us/graphql', {
    method: 'POST',
    headers: {
      'Authorization': `Bearer ${accessToken}`,
      'Content-Type': 'application/json'
    },
    body: JSON.stringify({
      query: query,
      variables: variables
    })
  });

  const result = await response.json();

  if (result.errors) {
    throw new Error(result.errors[0].message);
  }

  return result.data;
}
```

When the parsed response contains `errors`, the helper throws the first message. In any other case it returns `data`.